A developer on a Claude-powered podcast show-notes generator runs a second round of tests and saves the results in a folder called `v1-better-prompt`. The eval report shows only the original run, and no error appears.

The folder name is the cause. The report builder for evals made with `/claude-api build-eval` reads variant directories (one per tested version of the app) only when they are named exactly `baseline` or `v<N>`, such as `v1` and `v2`. It silently ignores `v1-better-prompt`, `variant_a` and anything else that doesn't match.

The fix is to rename the folder to `v1` and move the descriptive name into the first line of `change.md`, the file in that directory that explains what changed and why:

```markdown
Better prompt: shorter show notes with timestamps
```

With the directory named `v1`, the report builder picks up the second run.